An action template in Anthropic's email-agent demo (anthropics/claude-agent-sdk-demos) is a TypeScript file defining a reusable email operation, and creating one does not make it run. Two further things have to happen. The agent must supply parameters for the user's situation, which turns the template into an action instance shown as a button in the chat. The user must then click that button, at which point the action executes with the pre-filled parameters. The demo is meant for local development and should not be deployed to production.